**Is "Don't use default exports" a good CLAUDE.md rule?**

It is only half of one. The line tells Claude what to avoid but says nothing about what to write in its place, so the alternative is left open. In Claude Code's CLAUDE.md, a rule that prohibits something should also name the replacement.

Compare the two versions:

- Leaves it open: "Don't use default exports."
- Closes it: "Use named exports, not default exports."

The second version states the wanted behavior and the unwanted one in the same sentence, which leaves Claude nothing to misinterpret. Apply the pattern to any ban in your CLAUDE.md: whenever a line starts with "don't," check that it also says what Claude should do instead, and add that if it is missing.